Claude Platform on AWS, a commercial integration for billing and access through AWS, divides data responsibilities between two parties. Anthropic is the data processor for inference inputs and outputs. AWS processes billing and identity metadata under the marketplace model. Customers who use Claude this way are subject to Anthropic's data use terms, published at https://www.anthropic.com/legal.